**Replacing placeholder image data with a real capture**

Demo code for computer use on the Claude API can run with a fixed PNG string, but that string doesn't show the desktop. Working code grabs the actual screen and supplies that PNG, base64-encoded, in the same structure:

```python
[
    {
        "type": "image",
        "source": {"type": "base64", "media_type": "image/png", "data": png_base64},
    }
]
```

Here `png_base64` is your own variable for the encoded capture. This one-block list becomes the result content for a `screenshot` call of `computer_toolset_20260801`, and it is what the Python handler `capture_screenshot() -> list[ImageBlockParam]` returns.